A librarian's assistant app has Claude fetch reports from publishers' sites. Its developer set a download folder in the file rules, yet the files still land in the browser's usual location, and the model never sees their paths.

In the beta browser toolset (`browser_toolset_20260801`) of the Anthropic TypeScript SDK, the `downloadDir` option of `BetaNodeFilePolicy` does not move downloads. It bounds the paths that the model may see, and only when `exposeDownloadPaths: true` is set. Choosing the location is the job of the driver, the subclass that controls the browser. She should point it at one dedicated directory that lies outside every upload root and beyond the reach of the model's other tools.

```ts
new BetaNodeFilePolicy({
  uploadRoots: ['/task/uploads'],
  downloadDir: '/task/downloads',
  exposeDownloadPaths: true,
});
```

The policy compares `downloadDir` with the upload roots as written, ignoring letter case, so real paths are required and symlinks should not be passed.